**Q: Am I right that the Zoom plugin's Windows share capture example spots resolution changes inside the frame callback itself?**

You are. The example delegate for the Zoom Meeting SDK, in the partner-built Zoom plugin in Anthropic's knowledge-work-plugins repository, does so in `onRawDataFrameReceived`. That method first returns early if the frame pointer is null (`if (!data) return;`) and increments `m_frameCount`. It then compares the frame's width and height with the last seen values, held in `m_lastWidth` and `m_lastHeight`:

```cpp
if (width != m_lastWidth || height != m_lastHeight) {
    std::cout << "[Share] Resolution changed: " 
              << width << "x" << height << std::endl;
    m_lastWidth = width;
    m_lastHeight = height;
}
```

Routine logging happens on every 30th frame, using the test `m_frameCount % 30 == 0`.